**Can Claude build the slides for my sector comparison, or do I have to make the deck myself?**

Claude can build it. In the Create phase that finishes Claude's competitive analysis workflow, after the peer data is retrieved and analyzed, ask for a PowerPoint presentation and list the slides:

```
Create a PowerPoint presentation with 6 slides: title slide, market overview with sector growth, comparative metrics table ranking all the companies, growth trajectory charts showing quarterly revenue trends, valuation comparison with P/E and PEG ratios, and investment recommendation slide highlighting the most attractive opportunity.
```

The presentation is suitable for investment committee discussions or client meetings.